**Q: Our Owner set Claude Code policies on claude.ai. Can I remove the managed-settings.json file from the laptops where people use Cowork?**

Keep it. Cowork (local mode), meaning Cowork running in Claude Desktop, runs Claude Code on the member's own computer, so Claude Code's managed settings govern Cowork tasks as well as the terminal. A Cowork task, however, reads only managed settings that sit on that computer: a `managed-settings.json` file, or a Claude Code policy installed by your device management tool. Server-managed settings, the ones an Owner delivers from claude.ai, never reach Cowork tasks. Leave the file or device policy on every computer even when the keys are identical. One exception: if the Claude Desktop policy sets `requireCoworkFullVmSandbox` to `true`, Cowork tasks don't read the computer's managed settings either.